**Does wording matter with `/claude-api latency-optimize`? Bare command versus adding "make it faster", what differs?**

Whether it edits your code. Run bare, it reads the code that calls the Claude API and any timing logs, works out where the time goes, and describes two or three changes that fit, with each one's risk and what measuring would take. It makes none of them, and it closes by asking approval for billed timing at an expected cost.

```
/claude-api latency-optimize make it faster
```

That version does the same reading and then makes the changes, uncommitted and each revertible alone. Changes that cost money are the exception: they are proposed with a price until you choose a cost limit that covers them. Billed runs and commits each still need their own yes.